**Q: MCP has zero Lead Maintainers left. Who runs the project?**

The Core Maintainers do, temporarily. SEP-2148 (the MCP Contributor Ladder, created 2026-01-15) covers the case where no Lead Maintainer of the Model Context Protocol project remains. The Core Maintainers, who hold final decision-making authority for MCP's technical direction, must appoint a successor within 30 days.

Two different voting thresholds apply during that gap. Appointing the new Lead Maintainer takes a majority vote of Core Maintainers. Operating the project in the meantime takes a two-thirds vote of Core Maintainers, and that arrangement lasts until the new Lead Maintainer is appointed.